Short alt-text descriptions for a stock-photo site need very little deliberation, so the developer tells Claude Opus 5.5 not to reason at all. The reply is a 400 beginning `"thinking.type.disabled" is not supported for this model.` A second attempt with a small token allowance fails with the same wording about `"thinking.type.enabled"`.

Claude Opus 5.5 rejects both `thinking: {type: "disabled"}` and `thinking: {type: "enabled", budget_tokens: N}` at every effort level. Claude Opus 5.6 and Claude Sonnet 5.6 reject both as well, on Amazon Bedrock too, so changing to one of them does not help.

The working approach is to omit `thinking` and lower `output_config.effort`:

```json
{
  "model": "claude-opus-5-5",
  "output_config": {"effort": "low"}
}
```

The required `max_tokens` and `messages` fields stay in the request as before.